A Claude API request that exceeds its time limit is tried again by the Anthropic Ruby SDK under the default settings, since timeouts are among the errors that the SDK retries automatically. Code that must treat timeouts separately from other failures needs the class name to rescue, and that class is `Anthropic::Errors::APITimeoutError`. To stop timed-out requests from being repeated, create the client with retries switched off:

```ruby
anthropic = Anthropic::Client.new(max_retries: 0) # default is 2
```